Not every failed run pauses a scheduled deployment. In Claude Managed Agents (beta), a deployment with async tools enabled stays on its cron schedule even when a run's session turns out to be unable to use them. If this failure repeats, the remedy is a deployment update that sets `async_tools` to `{"type": "disabled"}`. Such runs can be recognized by their error type, `session_creation_rejected_error`.